**Checking who sent an authorization error**

A failed authorization attempt does not exempt an MCP client from verifying the issuer. The comparison of `iss` (the RFC 9207 issuer parameter) with the recorded issuer applies equally when the response reports an error. On a mismatch, nothing from the error details may drive the client's behavior or be shown to the user. The 2026-07-28 Model Context Protocol authorization specification states this as a MUST NOT and names the affected fields: `error`, `error_description` and `error_uri`.